A volunteer committee is organizing a neighborhood music festival. Dele, who chairs it, had Claude build a planning spreadsheet, and now the treasurer and the stage manager both need to add their own information to it. He wants everyone working in one place.

Sharing is built into Claude Sheets, the spreadsheet capability that Anthropic made available in beta on November 10, 2026. Dele shares the sheet, and his team can then work on it with him and with Claude. Anthropic's summary of the release describes the arrangement this way: "you, your team, and Claude edit it together."

Claude remains one of the editors after the sheet is shared. It makes its edits in the cells and outlines each change, so Dele can follow what Claude did while his committee works on the sheet.